A platform engineer is writing a viewer for her company's audit events and meets one with the word "taint" in its name. She needs a plain label for it, and she wants to show whether it affects one team's area or the whole organization.

In the Compliance API feed at `GET /v1/compliance/activities`, a taint is a compliance marker. The activity `org_taint_added` records that such a marker was added to an organization, for example the marker that records its HIPAA configuration.

Two optional, nullable fields fill her viewer. `taint` is the marker that was added. `workspace_id` is the tagged ID of the workspace the marker was applied to, and it is unset when the marker was applied at organization scope. So she displays "organization-wide" whenever `workspace_id` has no value.